Development scripts that call the Claude Messages API can draw down the same prioritized capacity as production traffic. Under an existing Priority Tier commitment (these are legacy and no longer sold), requests use Priority Tier, which is served ahead of other requests, without asking for it, because the default setting is `"auto"`. To leave that capacity untouched, a script sends the request on standard capacity only. In the Python SDK that takes one extra argument:

```python
client = anthropic.Anthropic()

message = client.messages.create(
    model="claude-sonnet-4-6",
    max_tokens=1024,
    messages=[{"role": "user", "content": "Hello, Claude!"}],
    service_tier="standard_only",
)
```

That argument is the `service_tier` parameter set to `"standard_only"`.